**We lean heavily on prompt caching. If we leave Claude Opus 4.8 for a newer model, does the discount on cache hits stay the same?**

It depends on where you go, because a cache read is priced as a share of the model's base input price and that share varies:

- **2.5%:** Claude Fable 5.2, Claude Mythos 5.2, Claude Fable 5.1, Claude Mythos 5.1
- **5%:** Claude Opus 5.6, Claude Opus 5.5, Claude Sonnet 5.6, Claude Sonnet 5.5
- **10%:** models outside those two groups, Claude Opus 4.8 among them

On Claude Opus 4.8 you pay 10% of $5, or $0.50 per million tokens. Claude Opus 5.6 works out to 5% of $4, which is $0.20, and Claude Fable 5.2 to 2.5% of $8, also $0.20.